A head of sales at a young company needs this week's numbers to decide where to focus, but the only analyst is busy until Friday. Meanwhile, customer comments pile up unread.

Anthropic's "The Claude Code guide for startups" (August 20, 2026) found that self-service data analytics was one of the most common processes accelerated by Claude. Nearly every company interviewed had some process for making quick decisions with fresh data, including unstructured data, because that fuels the pivoting essential to a startup.

The guide's examples show different approaches. Clay built an internal analytics agent. Heidi uses Claude Code to categorize customer and clinician feedback alongside usage data, which surfaces signals that matter for product insights. ClickHouse and Omni take the idea to their customers: both ship products that package this type of AI data analysis within them, powered by Claude.